`refusal` and `schema_enforcement_failed` are `stop_reason` values that should end a loop over the Claude TypeScript SDK's streaming beta tool runner. A refusal can cut a `tool_use` block off mid-input, and `schema_enforcement_failed` means the output never matched the schema. A plain text answer truncated by `max_tokens`, with no tool call, needs no such handling because the runner returns it as the final message.

```typescript
// inside: for await (const messageStream of runner)
const message = await messageStream.finalMessage();
if (message.stop_reason === "refusal") break;
if ((message.stop_reason as string) === "schema_enforcement_failed") {
  throw new Error("output never matched the schema");
}
```